**`org_domain_sso_routing_updated`**

`org_domain_sso_routing_updated` is a Claude Compliance API activity type that `GET /v1/compliance/activities` returns as an `OrgDomainSSORoutingUpdated` object. It records that a verified domain's single sign-on routing was saved or changed. The object lists the identity provider connections that the domain's users sign in through, once for before and once for after. When a save changed nothing, the two lists are the same, so the activity alone does not prove that the routing differs.